Deleting a transcript is up to you when an agent in Claude Managed Agents (beta) runs a session with skills, its file-based domain expertise. Sessions are stateful resources, so their transcripts are kept until that deletion happens. Apart from self-hosted Managed Agents covered by Legacy ZDR, the skills feature is not eligible for zero data retention, abbreviated ZDR.